**Our team lead says the REST API example in Anthropic's agentic coding guide demands 100% test coverage from Claude Code. Is that the number?**

The figure is lower. The sample prompt in "Scaling agentic coding across your organization" sets a minimum of 90% code coverage.

Coverage is one of six testing requirements. The prompt also asks for unit tests for all service functions and integration tests for all API endpoints. It wants test data factories for consistent test setup, both positive and negative test cases, and test scenarios for authentication and authorization. The tech stack portion of the same prompt names Jest with supertest for API testing.